One click on "Check this project" in a mobile-app agency's dashboard triggers several API calls to `claude-opus-5-6`. The developer wants a single token allowance for the click and suspects that each call would start with a fresh one.

Task budgets (beta, header `task-budgets-2026-03-13`) cover an agentic turn: everything Claude does in response to one user message that carries no tool results, over however many requests. Anthropic's example uses `task_budget: {type: "tokens", total: 100000}` for three requests. The first ends with a `bash` tool call and `stop_reason: "tool_use"`. The client runs the tool and resends the history with a `tool_result` appended, which continues the same turn, and Claude makes a second tool call. The third request brings that result, and Claude writes its final report and stops with `stop_reason: "end_turn"`. All three draw on the same 100,000 tokens.

The budget is advisory, while `max_tokens` is the enforced cap on each individual request.